A colleague told Aisha, a site reliability engineer, to run `/heapdump` in Claude Code. She typed `/`, scrolled the whole list twice and couldn't find it, then began wondering whether she lacked access.

Its absence is intentional. Claude Code keeps a few available commands out of the `/` menu by design, and `/heapdump` is one of these hidden commands. Browsing won't reveal it.

To use it, Aisha types the complete name at the start of her message:

```
/heapdump
```

Claude Code lists a hidden command only once its full name has been typed, and submitting the full name runs it. Hidden commands differ from unavailable ones: submitting a command that isn't available to her yields "Unknown command" or a message that explains why it's unavailable.